**Q: I thought MCP was strictly Claude calling out to tools. Can something outside, like my CI system, send a message into a running Claude Code session?**

Yes, MCP in Claude Code can work in that direction too. A Model Context Protocol server can act as a *channel*, which means it pushes messages directly into your session. Claude can then react to external events such as CI results, monitoring alerts, or chat messages. A channel can deliver things like Telegram messages, Discord chats, or webhook events while you're away from the keyboard. You have two ways to get one: adopt an officially supported channel, or build your own channel server.